**Q: What goes inside a `file` block on the `anthropic_skill` resource?**

A `file` block in the Anthropic Terraform provider's `anthropic_skill` resource describes one file of a Claude skill. It requires `path`, the file's path within the skill, such as `"my-skill/SKILL.md"`. It then takes exactly one of two arguments: `content`, the file's content as UTF-8 text, or `source`, the path of a file on disk to upload. The schema lists each of them as optional, but a block should have neither both nor none.

This block uses `content`:

```terraform
file {
  path    = "sql-style/conventions.md"
  content = "- lowercase keywords\n- one clause per line\n- prefer CTEs\n"
}
```